**`allowed_domains` on the web tools**

`allowed_domains` is the allowlist setting on each web tool in Claude Managed Agents (beta). Java and PHP call it `allowedDomains`, and C# and Go call it `AllowedDomains`. Set an allowlist on each tool, with different content for each: on `web_fetch`, include only the sites the agent needs, and on `web_search`, include the sites you want results from.